Shopify faced two challenges, according to Anthropic's "The Enterprise AI Transformation Guide for Retail." One concerned merchants: running an online business takes expertise in marketing, analytics, inventory management and customer engagement, and small merchants and first-time entrepreneurs often lack the resources for dedicated specialists. The other was internal, since Shopify's own teams needed faster ways to build tools without bottlenecking on engineering resources.